Marek, a DevOps engineer, saw a colleague's Claude Code configuration in which an HTTP server's tools were available to Claude right away. His own deployment-tools server is not an HTTP server, so he assumed the trick didn't apply to him.

It does apply. The colleague used `alwaysLoad`, a field in a Model Context Protocol (MCP) server's configuration, and Claude Code accepts that field on all server types. Marek can add `"alwaysLoad": true` to his server's entry as it stands.

The field exempts the server from tool search, the default behavior that defers MCP tools and discovers them on demand. His server's tools then load into context no matter how `ENABLE_TOOL_SEARCH` is set. Because upfront tools consume conversation context, the setting suits a small number of tools that Claude needs every turn.